Session traffic and health checks arrive at Claude Code's self-hosted Agent Proxy on separate ports. Runners and sessions treat the proxy as an HTTPS proxy and connect to its main listener, whose address comes from `SELF_HOSTED_AGENT_PROXY_LISTEN_ADDR`. Monitoring systems, probes, and load balancer health checks use a second listener that serves plain HTTP. Ideally only those clients can reach it, or it is bound to `127.0.0.1`. This second one is the health listener, configured through `SELF_HOSTED_AGENT_PROXY_HEALTH_ADDR`.